The Adspirer Advertising Agent is a Claude marketplace plugin for running ad campaigns through Adspirer's hosted MCP (Model Context Protocol) server. Beyond launching campaigns, its listing names three further jobs. It can find wasted spend in advertising, it can audit conversion tracking, and it can write ad copy that the listing describes as "on-brand".